A solutions architect reviews a design in which the main assistant always hands certain jobs to fixed helper assistants, and she questions whether those handoffs should be wired in permanently. StockPilot, Anthropic's Code with Claude 2026 workshop on an inventory agent, shows one measured alternative.

The original agent had 3 hardcoded subagents, each a separate agent with its own context window and goal. After the workshop's measured decomposition there were 0 hardcoded subagents, and delegation became a runtime decision. The workshop's framework places subagents at the more powerful, more costly end, past tool calls and skills, and offers a smell test: if a subagent's output is one number, it shouldn't be a subagent. In the third build cycle, participants enable `forecasting`, drop `forecast_demand`, and decide how, or whether, a second agent gets involved.